Getting raw protein counts out of Seurat for totalVI means exporting the counts slot, not the data slot. The scvi-tools skill in Anthropic's bio-research plugin shows the R call in its troubleshooting guide:

```r
GetAssayData(seurat_obj, assay = "ADT", slot = "counts")
```

After import, raw counts can be confirmed by a minimum of 0 and by integer values, tested with `np.allclose(protein, protein.astype(int))`. The `protein` matrix in that test is read from the AnnData field `adata.obsm["protein_expression"]`.